**No errors in the logs, so the fallback model ran at the effort I asked for. Correct?**

A clean log doesn't prove that. In server-side fallback (beta, `server-side-fallback-2026-07-01`), when the fallback model doesn't support an effort or thinking value, the value falls to that model's default and the API raises no error. The response succeeds, yet the answer can look as if your setting was ignored. To control what the fallback model uses, set the field on that model's entry in `fallbacks`, with a value the model supports. An entry can set `model`, `max_tokens`, `output_config`, `speed` and `thinking`.